Felix, a freelance web developer, taps the screen-refresh shortcut twice by habit and worries about wiping his Claude Code conversation. He also switched off a tool server and wants his server listing to stop contacting it.

Claude Code 2.1.238 covers both concerns. In fullscreen, Ctrl+L and Cmd+K were changed to always just repaint. The double-press `/clear` shortcut was removed, and 1-row nvim terminals no longer trigger automatic `/clear` loops. Two quick presses only redraw Felix's screen.

The same version changed `claude mcp list` and `claude mcp get` to show disabled MCP servers as `⊘ Disabled` instead of connecting to them for a health check. Felix runs:

```bash
claude mcp list
```

The server he switched off appears with the `⊘ Disabled` label, and the command does not connect to it for a health check.